Live hotel-concierge chats run around the clock through a vendor's main Google Cloud project. To avoid creating anything new, an engineer proposes reusing that project for the hotels whose retained Claude prompts will go to the vendor's own bucket.

That choice risks an outage. A platform offering Enterprise Frontier Safeguards (EFS) on Claude models on Google Cloud (Google managed), which is in beta (Preview), needs a project with no production traffic, because the project's requests can be refused during setup. The project must serve only end customers with EFS, and the person setting it up must hold the Owner role on it.

Some situations call for a conversation with the Anthropic account team before going further: when another of the company's Anthropic organizations uses the project, and when the company uses domain-restricted sharing or VPC Service Controls.